**Q: I keep seeing "Runway Agent" mentioned alongside Claude. Am I right that the agent runs on Claude and handles a whole project rather than single clips?**

Yes on both counts. Runway Agent is powered by Claude, and it sits at the center of Runway Creative, Runway's AI platform for generating and editing video, images and audio. Its job spans three stages. It starts with a brief, meaning the user's description of what they want made, and turns that brief into a plan. It then builds the assets the plan calls for. Finally, it assembles those assets into the finished piece. Planning, asset creation and assembly all belong to the agent's role in the platform.